**Showing how email threads connect in the email agent demo**

Thread relationships are the subject of one example in an undated UI state proposal for the Claude Agent SDK email agent demo. The listener `thread-builder-listener.ts` would build them. They would be drawn as a D3 graph by `thread-graph.tsx` and as a network of participants by `participant-network.tsx`. Two actions apply: `archive-thread.ts` archives an entire thread, and `mute-thread.ts` mutes a conversation. The persistent state behind it, declared in TypeScript in `thread-visualizer.ts`, begins as:

```typescript
initialState: { threads: [] }
```

That state has the ID `thread_visualizer`, and the use case is called the Email Thread Visualizer.